**Q: I heard built-in mods get a pass from `hipaa-default` on file and process calls. True?**

A: True, unless a hook rewrote the call. Under Claude Code's `hipaa-default` mod, a mod's `$.fs.read`, `$.fs.list`, `$.fs.stat`, `$.fs.exists`, `$.fs.write`, `$.process.run` and `$.process.spawn` meet the `blocked-tool` and `unread-ceiling` rules as the equivalent tool call would (`Read`, `Write` or a `Bash` line), with `op` naming the call. For these calls a built-in mod passes as the organization's mod does. The bundled `sec-default` mod's `$.fs.stat` passes too when it targets a `.claude` folder, or a settings file or `keybindings.json` in one, as `next.origin.provenance` tells it.